Wen is a sales operations analyst at a software company that sells to counties. Her team keeps an inventory of every add-on connected to Claude, and each entry must record the exact names of the tools that the add-on provides.

The one she is documenting today is Civic IQ, which offers sales intelligence for selling to US state and local government. Its listing in the Claude marketplace names 14 tools:

```
account_details
create_alert
delete_alert
discover_contracts
find_nearby_agencies
find_vendors
get_contacts
get_workspace_signals
list_alerts
list_digest_workspaces
search_rfps
search_signals
search_vendor
get_signal
```

Wen copies the names exactly, noting that `find_vendors` and `search_vendor` are separate entries, as are `search_signals`, `get_signal` and `get_workspace_signals`. Her salespeople ask in plain language, and Civic IQ searches its government data. She also records that a Civic IQ account is required and that managing a user's own alerts is the only thing Civic IQ changes.